**Q: Our upgrade of self-hosted Claude Managed Agents went badly. We went back to the previous release, but it won't run against the database anymore. Are we stuck on the new version?**

No. This is the situation that a database restore exists for. The upgrade migrated your database, and the old release is refusing the migrated version. A restore replaces the deployment's database with a backup and then starts the release that the backup came from, which completes the rollback.

Weigh the cost before you start. A restore discards everything that clients have written since the backup started. The cutoff is the moment the backup began, so writes made while you were running the new release don't survive.